**Once the Claude Small Business plugin is installed, I can just set it and forget it, right?**

No. Using the Small Business plugin well is an act of delegation, and it takes two moves from you. First, put the job into plain words so that Claude picks the right skill, meaning the set of instructions written for that task. Second, stay involved while the work happens and read what Claude stages before anything goes out. Treat Claude as a collaborator you direct: it brings the capability, while the intent behind the job and the judgment calls remain yours. If Claude drafts supplier emails, for example, you read them and decide whether they should be sent.